`max_uses` is an optional parameter of the web search tool in the Claude Messages API that caps the searches made in a single turn. A search that fails still uses up one of the allowed attempts. As a guide for sizing, a single-fact query typically takes 1–3 searches, and comparative or multientity research can need 10 or more.

```json
{"type": "web_search_20250305", "name": "web_search", "max_uses": 5}
```